Very large documents, several documents at once, or a need to optimize cost and performance are the signs that a Claude API application may gain from sending Claude selected chunks instead of full text. The technique for doing so is Retrieval Augmented Generation (RAG). Adopting it should follow an analysis of benefit against complexity for the specific application, because RAG demands many technical decisions and more effort than putting everything in one prompt.